An eval can blame a model for problems that come from its plumbing. If an infra error, a truncated response, a broken tool or a retry delay is recorded in the same column as real model results, the numbers credit or charge the model for it. This mistake is called conflation, and it is named as the central failure mode for the code that sets up, runs and records trials. The term comes from the harness design checks in `references/audit.md`, the Phase 1 checklist of the eval-audit-and-sweep skill in Anthropic's Code with Claude workshop "Picking the Right Model".